`COMPOSE_FILE` must list every Compose file, including `docker-compose.yml` and any `docker-compose.override.yml`, if your self-hosted Claude Managed Agents stack uses extra files and you're restarting its database after a full disk. Also export `COMPOSE_PROJECT_NAME` for a custom project name, and unset the three `ANTHROPIC_` variables, or Compose hands their values to the server for model calls. Restart from the Compose directory:

```bash
unset ANTHROPIC_BASE_URL ANTHROPIC_API_KEY ANTHROPIC_AUTH_TOKEN
export COMPOSE_FILE=docker-compose.yml:docker-compose.egress.yml
docker compose restart postgres
docker compose up -d
```

The `COMPOSE_FILE` value is an example.